A user who wants a weekly summary written for them, while keeping control of whether anyone else gets it, can have Claude prepare a draft at the end of each week. The draft stays in the direct message as a forwardable note (an artifact), unsent, and choosing recipients is left to the user. In Claude Tag, this is set up as a Friday recap routine.